**Plan: default every research job to Claude Fable 5.2 at `high`, since the frontier model must write the best reports. Objections?**

**Answer:** Anthropic's November 2026 DeepResearch Bench II data doesn't support that assumption. Fable 5.2 was run before its release on 46 tasks, without the four biology tasks. At `high` effort it scored 57.7% for $4.86 USD per task on the 44 tasks that every setting answered and the judge fully graded.

Against Claude Sonnet 5.5 at `high`, it was 0.5 points ahead (95% interval -1.2 to 2.2, which includes zero) at 4.3 times the cost. Against Claude Opus 5.5 at `medium`, it was 1.9 points behind (-3.6 to -0.2) at 2.9 times the cost. Compare the models on your own tasks before committing.